**Suppose the MCP Filesystems Working Group agrees on a change to the protocol spec. Is that agreement enough to get it in?**

No, the group's agreement is only the first step, and the rest depends on the kind of change. For an additive change to the Model Context Protocol (MCP) specification, the Filesystems Working Group reaches consensus and the change then needs Core Maintainer approval. A breaking or fundamental change has a higher bar: WG consensus first, then Core Maintainer approval plus wider review. Core Maintainers therefore sign off in both cases, and wider review is the extra requirement for breaking or fundamental changes.